**Q: I'm new to this. With the Era Context plugin in Claude, linking a bank is a separate tool from the ones for viewing accounts and balances, correct?**

Correct. Era Context, the personal finance plugin in the Claude marketplace, lists three tools in this area, under two different name prefixes. The bank-linking tool is `connections__connect_bank_account`, the only tool with the `connections` prefix. The other two carry the `accounts` prefix: `accounts__check_account_balance`, whose name refers to checking a balance, and `accounts__list_financial_accounts`, whose name refers to listing financial accounts. Together these three make up the plugin's account and connection tools.